Two attempts by the student must come before the skill shows any model, in the most teaching-oriented mode of the legal-clinic plugin from the anthropics/claude-for-legal repository. Drafting belongs to the law student, and the skill contributes Socratic feedback without generating work product. According to the plugin's `build-guide` skill, this mode suits seminar-style clinics or cases where learning is the main goal, and it is the slowest of the three pedagogy postures a supervisor can select. Its name is "teach".